# Questions from former users of the Claude Science desktop app

**Can I still use the standalone Claude Science app?**
No. The desktop app has closed. Claude Science has moved into Claude, where it is available to turn on.

**What about the work I did in the app?**
You can add it to Claude at claude.ai/move-claude-science.

**Where are my files kept when I use Claude Science in Claude?**
On Anthropic's servers, alongside the chat. That covers the files you attach for Claude to use and the figures, tables, and other files Claude makes and sends you.

**Are they encrypted?**
Yes. Anthropic encrypts them both in transit and at rest.

**Can other members see them?**
Your files aren't shared with other members unless you share them.

**Does that change on a Team or Enterprise plan?**
On those plans the files are stored in your organization's account and kept under the organization's retention policy. Your organization may also be able to reach them through data exports.

**My data is on a lab cluster. Do I have to attach it?**
Attaching isn't the only route. If you connect a server, lab machine, or cluster, the code Claude runs can use files where they are.

**So does nothing from that machine end up in the chat?**
Some of it does. Anything Claude reads or copies from the connected machine is saved in your chat. The code's printed output is saved as well, along with figures and previews of new files.